**Where do I put rules so I don't repeat them every session?**

*Every morning I tell Claude Code "always run the tests before committing," and in long sessions it sometimes drops that. Is there somewhere permanent?*

Write it in CLAUDE.md, a markdown file of persistent instructions that you author for Claude. Claude Code loads it when every session begins, delivering it as a user message that follows the system prompt. It suits project conventions, architecture notes, and "always do X" rules like yours. It also helps in long sessions: compaction, the automatic summarizing of a conversation, may lose instructions you gave only in chat, but a CLAUDE.md at the project root survives and is read again from disk afterward.